An engineer adding a Claude assistant to a warehouse picking app in .NET has pasted a snippet that mentions `MessageCreateParams`, `InputSchema` and `Model`. The top of the file was cut off, so she can't tell which namespace each short name should point to.

The snippet uses the tool runner, the beta helper in the Claude C# SDK that runs tools and manages the conversation. Anthropic's example for it pins those names with three aliases. `MessageCreateParams` and `InputSchema` resolve to the beta namespace, `Anthropic.Models.Beta.Messages`, while `Model` resolves to `Anthropic.Models.Messages.Model`, a path with no `Beta` in it.

```csharp
using System.Text.Json;
using Anthropic;
using Anthropic.Helpers.Beta;
using Anthropic.Models.Beta.Messages;
using MessageCreateParams = Anthropic.Models.Beta.Messages.MessageCreateParams;
using InputSchema = Anthropic.Models.Beta.Messages.InputSchema;
using Model = Anthropic.Models.Messages.Model;
```

With this header she can write `Model = Model.ClaudeOpus5_6` inside the `MessageCreateParams` she passes to `client.Beta.Messages.ToolRunner`.